**Briefing for maintainers: anthropics/claude-code-security-review**

*Status.* This GitHub Action, named Claude Code Security Reviewer, applies Anthropic's Claude Code tool to pull request (PR) changes for semantic, context-aware security analysis. The README advises using the Claude Security plugin's GitHub Action in its place.

*Main risk.* The action has not been hardened against prompt injection attacks, so its use should be confined to trusted PRs. As a safeguard, the README recommends the repository setting "Require approval for all external contributors", under which workflows wait until a maintainer has reviewed the PR.

*Scope.* On a PR, only changed files are analyzed. The README says the action works with any programming language, uses Claude's reasoning (Opus 5.6 by default) to understand code semantics beyond pattern matching, filters false positives to cut noise, and comments on PRs automatically.

*Claimed coverage.* The README lists ten categories:

- Injection: SQL, command, LDAP, XPath, NoSQL, XXE.
- Authentication and authorization: broken authentication, privilege escalation, insecure direct object references, bypass logic, session flaws.
- Data exposure: hardcoded secrets, sensitive data logging, information disclosure, PII handling violations.
- Cryptography: weak algorithms, improper key management, insecure random number generation.
- Input validation: missing validation, improper sanitization, buffer overflows.
- Business logic: race conditions, time-of-check-time-of-use (TOCTOU) issues.
- Configuration security: insecure defaults, missing security headers, permissive CORS.
- Supply chain: vulnerable dependencies, typosquatting risks.
- Code execution: RCE (remote code execution) via deserialization, pickle injection, eval injection.
- Cross-site scripting (XSS): reflected, stored and DOM-based.